Pairing an API key with a named profile was tolerated by the Anthropic Go SDK v1, which sent the key and logged a warning. The same call, `anthropic.NewClient(option.WithAPIKey(apiKey), option.WithProfile("work"))`, produces a v2 client whose Claude API requests all fail. The fix is to keep the single credential you want:

```go
client := anthropic.NewClient(option.WithAPIKey(apiKey))
```

The rule covers any two of the five credential options in v2: `option.WithAPIKey`, `option.WithAuthToken`, `option.WithConfig`, `option.WithProfile` and `option.WithFederationTokenProvider`.